# Lab exercise: deriving SPIRE configuration for the Claude API from five inputs

**Scenario.** A pod must authenticate to the Claude API through Workload Identity Federation with a JWT-SVID, the signed identity token that SPIRE issues.

**Inputs.** Trust domain `prod.example.com`; discovery host `oidc-discovery.prod.example.com`; cluster `prod-cluster`; namespace `inference`; Kubernetes service account `worker`.

**Task 1: write the Server settings.**

```text server.conf
server {
    trust_domain = "prod.example.com"
    jwt_issuer   = "https://oidc-discovery.prod.example.com"
    # ...
}
```

Two different inputs feed these lines. The trust domain scopes the token's `sub` claim, while the issuer URL is the place Anthropic fetches signing keys from. Nothing requires them to share a hostname.

**Task 2: write the OIDC Discovery Provider settings.**

```text oidc-discovery-provider.conf
domains = ["oidc-discovery.prod.example.com"]

server_api {
    address = "unix:///run/spire/sockets/private/api.sock"
}

acme {
    email        = "platform@example.com"
    tos_accepted = true
}
```

The discovery host reappears under `domains`. The provider must be able to reach the SPIRE Server socket named in `address`. It serves the discovery document and JSON Web Key Set over HTTPS, and the `acme` block handles TLS. A load balancer that terminates TLS is the other accepted arrangement.

**Task 3: register the pod.**

```bash
spire-server entry create \
  -spiffeID spiffe://prod.example.com/ns/inference/sa/worker \
  -parentID spiffe://prod.example.com/spire/agent/k8s_psat/prod-cluster/NODE_UID \
  -selector k8s:ns:inference \
  -selector k8s:sa:worker
```

Here the trust domain shows up in both IDs, and the discovery host shows up nowhere. Replace `NODE_UID` with the output of `kubectl get node <node-name> -o jsonpath='{.metadata.uid}'`.

**Check your understanding.** Does this entry cover pods on every node? It does not, because the parent is one node's auto-generated agent ID. Cluster-wide registration parents the entry to a node alias.